# Migration guide: from hand-written `fetch` calls to the Anthropic TypeScript SDK

Code that calls the Claude API through plain `fetch` carries chores that the SDK takes over, and it meets one check that it didn't have before.

**Delete the version header.** The SDK sets `anthropic-version` on its own, to the API version that goes with the SDK's major version. Carrying your old value over through the per-request `headers` option is allowed, though the types might then be incorrect and other behavior unexpected or undefined.

**Replace the paging loop.** List methods return results in pages. To visit every item, iterate over the call, and the SDK requests further pages when it needs them:

```typescript
for await (const messageBatch of client.messages.batches.list({ limit: 20 })) {
  console.log(messageBatch);
}
```

If your loop does work between pages, await the call instead. The result is one page, with items in `data` and two methods for moving forward:

```typescript
let page = await client.messages.batches.list({ limit: 20 });
console.log(page.data);
while (page.hasNextPage()) {
  page = await page.getNextPage();
  console.log(page.data);
}
```

**Keep a custom parser if you need it.** Most methods return an `APIPromise`. Its `.asResponse()` method hands back the raw `Response` as soon as a successful response's headers arrive, with the body unread. Choose `.withResponse()` when you want parsed data alongside the `Response`. An error status makes either one throw an `APIError`, so status checks become error handling.

**Expect a new refusal.** With no `timeout` set, a non-streaming Messages request with `max_tokens` over 21,333 triggers an `AnthropicError` and isn't sent, because the SDK estimates more than 10 minutes for it. Stream the response (recommended), cut `max_tokens` to 21,333 or below, or, as a last resort, set a `timeout`.